To avoid making the same validation call again and again, the backend of a Zoom integration can cache the information it has retrieved about an OAuth access token, such as the scopes the token carries. This practice is called token caching. It is recommended in the authorization-patterns reference of the Zoom plugin for Claude, a partner-built plugin in the `anthropics/knowledge-work-plugins` repository, as one of six best practices for a developer's own authorization logic.